**Q: I'm fairly new to this, and I assumed my bill for Claude on AWS is basically set by the per-token price, so there isn't much I can do about it. Is that right?**

Not according to Anthropic. Its description of the webinar "Tokenomics on AWS: Control and optimize your Claude spend" says the price per token is "only part of what you pay to run Claude on AWS" and that the remainder comes down to setup. It names three things that shape the final bill: the default models, the admin controls, and how agents are built. The customer controls all three, Anthropic says. The session, scheduled for October 21, 2026, is meant to show how to optimize that cost.